# Three comparisons with Claude Fable 5, and the limits on each

Statements of the form "Claude Fable 5.1 does more of this than Claude Fable 5" are easy to overgeneralize. Each of the three below holds under specific conditions.

## Search and retrieval

*The difference:* Claude Fable 5.1 is less likely than Claude Fable 5 to call a search or retrieval tool and more likely to answer from memory.

*The condition:* this applies at `low` effort.

*The response:* in some cases it is enough to change effort mid-conversation, raising it for the turns that need a lookup and not for the whole conversation.

## Safety classifiers

*The difference:* Claude Fable 5.1's classifiers wrongly block harmless requests less often.

*The condition:* the baseline is Claude Fable 5's classifiers as they were at launch. Fewer false positives does not mean none.

*The response:* keep handling `stop_reason: "refusal"`, the value a blocked request returns. Security review is not off limits, since finding vulnerabilities in source code is permitted.

## File edits

*The difference:* Claude Fable 5.1 is more inclined than Claude Fable 5 to rewrite an entire text file where a targeted edit would do.

*The condition:* the concern is efficiency, because the finished file is usually the same either way. The extra output tokens and time apply unless the file is short or most of it is changing. Regenerating a ten-line config file is of little consequence, whereas regenerating a long module to rename one variable is wasteful.

*The response:* append an instruction to the system prompt or first user message asking for surgical edits when the end result is unaffected. Claude Fable 5.1 then acts like Claude Fable 5 on small and medium changes.